Source data verification (SDV) is the clinical trial activity in which a monitor compares data in the electronic case report form (eCRF) with the source documents to verify accuracy, completeness and consistency. The clinical-trial-protocol skill in Anthropic's anthropics/healthcare repository specifies two levels. Key data points receive 100% SDV, and these are the primary endpoint, serious adverse events (SAEs), eligibility and informed consent. Other data points receive targeted SDV, carried out on a sample of participants.